A bench scientist wants gene expression numbers from his RNA samples, but the only computer he can use is short on memory. He needs to know which alignment method to pick. The nextflow-development skill in Anthropic's bio-research plugin covers this choice for the nf-core rnaseq pipeline, which handles RNA-seq data and is listed at version 3.22.2. The skill recommends star_salmon as the aligner and names hisat2 as the option for low memory.

With his limited machine, hisat2 is the choice that the skill points to. A colleague without that constraint would follow the recommendation and use star_salmon. The aligner is a decision point in Step 5, Configure & Run, where the skill tells Claude to confirm it with the user, along with the reference genome, before the pipeline runs on real data.